**Q: Pages of product rules go into our system prompt. How should a concision request for Claude Opus 5 be structured in something that size?**

Use two pieces. Claude Opus 5's default user-facing responses run longer than those of prior Opus models, so the first piece is a short, explicit instruction. This one suits a user-facing multi-turn product:

```text
Keep responses focused, brief, and concise. Keep disclaimers and caveats short, and spend most of the response on the main answer. When asked to explain something, give a high-level summary unless an in-depth explanation is specifically requested.
```

The second piece is a brief reminder placed near the end of the long system prompt:

```text
<tone_preference>
Keep outputs reasonably concise.
</tone_preference>
```

With this wording, users who specifically ask for an in-depth explanation can still get one.